**Reading generated values out of Claude's response**

When Claude invents values for a prompt template's placeholders, each value arrives inside an XML tag named after its placeholder, so `{{QUESTION}}` corresponds to `<QUESTION>...</QUESTION>`. The Claude Cookbook notebook "Generate synthetic test data for your prompt template", written in Python for the Claude API with `claude-sonnet-5-5`, slices the response `result` at `<variables>` and ignores anything earlier. It then loops over the placeholder names in `variables`, skips any name whose tag is missing, and collects the trimmed values in the dictionary `extracted_variables`.

```python
extracted_variables = {}
for var in variables:
    var_match = re.search(f"<{var}>(.*?)</{var}>", result[result.index("<variables>") :], re.DOTALL)
    if var_match:
        extracted_variables[var] = var_match.group(1).strip()
```